**Finding the answer text wherever it lands**

Position says nothing reliable about a block's kind in a Claude Opus 5.6 response. Any reply can lead with `thinking` blocks, since thinking can't be absent from a request to this model. Applications that never requested thinking on Claude Opus 4.1, 4.5, 4.6, 4.7 or 4.8 ran with it off, and may index the first block or stream it as text. Both habits break on the newer model. Messages API code in Python should test each block's `type`:

```python
texts = [block.text for block in response.content if block.type == "text"]
```